# Code review: assertions for the `csv-analyzer` Agent Skill

Assertions are verifiable statements about what a skill's output should contain or achieve. A teammate proposed this list for the test case that asks for a bar chart of the top 3 months by revenue:

```json
"assertions": [
  "The output is good",
  "The output uses exactly the phrase 'Total Revenue: $X'",
  "The chart feels right visually"
]
```

**First entry: too vague.** A grader has nothing to check "good" against, so it can't be marked pass or fail.

**Second entry: too brittle.** A correct answer that words the total differently would fail this check.

**Third entry: move it out of the list.** Visual design, writing style and whether an output "feels right" are hard to break into pass/fail checks. Human review catches them better, and assertions should be kept for what can be checked objectively.

**What to write instead.** Strong assertions are programmatically verifiable, like "The output file is valid JSON"; specific and observable, like "The bar chart has labeled axes"; or countable, like "The report includes at least 3 recommendations".

**Placement is correct.** Assertions are an array of strings under the key `assertions`, inside each test case in `evals/evals.json`, alongside `id`, `prompt`, `expected_output` and `files`. The revised test case:

```json
{
  "id": 1,
  "prompt": "I have a CSV of monthly sales data in data/sales_2025.csv. Can you find the top 3 months by revenue and make a bar chart?",
  "expected_output": "A bar chart image showing the top 3 months by revenue, with labeled axes and values.",
  "files": ["evals/files/sales_2025.csv"],
  "assertions": [
    "The output includes a bar chart image file",
    "The chart shows exactly 3 months",
    "Both axes are labeled",
    "The chart title or caption mentions revenue"
  ]
}
```